**`@mcp.prompt` in a Python MCP server**

`@mcp.prompt` is the decorator used to define a prompt in a Python Model Context Protocol (MCP) server. A prompt is a set of user and assistant messages that clients can use. The function under the decorator is the prompt function: it receives the client's arguments as keyword arguments and returns formatted messages that are ready for the AI model.